Claude Code's workflow size guideline, which advises Claude on how many agents to aim for in a dynamic workflow, takes four values. `small` aims for fewer than 5 agents, `medium` for fewer than 10, and `large` for fewer than 50. With `unrestricted`, no guideline is sent and Claude sizes the workflow to fit the task. Each count is advice, so a prompt asking for another scale can override it.